# Code review: subscription handling in an MCP server

This review covers the messages that a new server emits for `subscriptions/listen`, the notification-stream request in Model Context Protocol (MCP) specification version 2026-07-28. The test client used `"id": 1` and this filter. The server under review has no support for prompt-list notifications.

```json
{"promptsListChanged": true, "resourceSubscriptions": ["file:///project/config.json"]}
```

**1. The acknowledgment echoes the whole filter.** The server copied the request's filter into `notifications/subscriptions/acknowledged`, including `promptsListChanged`. That field is meant to report the subset the server agreed to honor, with unsupported types omitted. Clients SHOULD compare it with their request, so the echo misleads them. Send this instead:

```json
{"jsonrpc": "2.0", "method": "notifications/subscriptions/acknowledged", "params": {"_meta": {"io.modelcontextprotocol/subscriptionId": 1}, "notifications": {"resourceSubscriptions": ["file:///project/config.json"]}}}
```

**2. An unrequested type appears on the stream (blocking).** The log shows `notifications/tools/list_changed`, although the filter has no `toolsListChanged`. A server MUST NOT send notification types that the client has not explicitly requested.

**3. The resource update is correct.** It names the URI and carries the subscription ID, so it needs no change:

```json
{"jsonrpc": "2.0", "method": "notifications/resources/updated", "params": {"_meta": {"io.modelcontextprotocol/subscriptionId": 1}, "uri": "file:///project/config.json"}}
```

**4. Shutdown closes the stream silently.** When the server itself ends a subscription, it SHOULD first reply to the original request with a successful completion result:

```json
{"jsonrpc": "2.0", "id": 1, "result": {"resultType": "complete", "_meta": {"io.modelcontextprotocol/subscriptionId": 1}}}
```

Keep the result to the standard result fields and subscription metadata, with no method-specific data. The subscription ID has to match the `id` of the `subscriptions/listen` request, and the stream closes after this message.